Does an empty answer from the Claude API always come free? Not necessarily. When a safety classifier stops a request before the first word of output, a charge still applies for some policy categories. When the classifier cuts in after output has started, the call is billed, although your app should discard the partial text. Arrival time and refusal category together decide refusal billing.